**Three path roots in the Zoom Events API: events, hubs and videos**

The Zoom plugin is a partner-built Claude plugin in Anthropic's knowledge-work-plugins GitHub repository, made for planning, building and debugging Zoom integrations. It includes an endpoint inventory for the Zoom Events API in `skills/rest-api/references/events.md`, which groups operations by tag. Four of those tags are Tickets (five operations), Video On-Demand (nine), Video On-Demand Registrations (four) and Videos (two). Every path is relative to the base URL `https://api.zoom.us/v2`.

These groups are easiest to remember by the identifier that anchors each path.

Tickets belong to an event, so their paths carry an `eventId`. A GET request to `/zoom_events/events/{eventId}/tickets` lists the event's tickets under the operation ID `getTickets`. A POST request to the same path creates tickets under the operation ID `createTickets`.

Video On-Demand (VOD) channels belong to a hub rather than an event, so their paths carry a `hubId`. The collection path is `/zoom_events/hubs/{hubId}/vod_channels`. GET on it lists channels (`getVODChannels`), and POST on it creates a VOD channel (`createVodChannel`).

Video metadata has no parent in its path. The address `/zoom_events/videos/{videoId}/metadata` needs only the `videoId`, with neither an event ID nor a hub ID. GET returns the metadata for that specific video (`getVideoMetadata`), and PATCH updates it (`updateVideoMetadata`).

```
/zoom_events/events/{eventId}/tickets
/zoom_events/hubs/{hubId}/vod_channels
/zoom_events/videos/{videoId}/metadata
```

The segment after `/zoom_events/` therefore shows which identifier a caller must hold first: an event ID for tickets, a hub ID for VOD channels, and a video ID for metadata.